Keeping one company's paused RFQs and supplier tracker apart from another's depends on knowing which plant a task concerns. A Claude for Manufacturing skill therefore never combines the open work of two companies, and it asks which plant is meant, ahead of reading any page, if several `Plant setup:` pages exist and the person has not named a company. A missing setup page does not block the Open work page, which takes its title from the company the person gives; "unnamed plant" is not allowed, so the skill asks when no name is offered. These rules are in the plugin's `shared/replies.md`.